The GitHub repository anthropics/k12-teacher-skills contains the source code and evaluation framework for the agent skills included with Claude for Teachers. Its CONTRIBUTING.md lists the prerequisites for contributors as "None." and gives a development setup that consists of a single command, which clones the repository:

```
git clone https://github.com/anthropics/k12-teacher-skills
```